Jason Clinton, Anthropic's Deputy CISO, defines a security chief's responsibility in the age of agentic AI as making agentic risk legible and bounded. He rejects zero risk as the goal. His reasoning, given in "Zero risk isn't the job: a CISO's guide to agentic AI," is that legible, bounded risk lets security leaders deliberately accept what they can manage, "so the business moves on our terms instead of around us."